Reacting to what happens during a meeting and releasing what the meeting used are the last two jobs of a Zoom Meeting SDK integration in Unreal. Event handling goes through the wrapper event interfaces and is step four of the five-step sequence. Step five is cleanup with session and resource release. Both steps appear in the Unreal lifecycle workflow document of the Zoom plugin's Meeting SDK skill.